**Starting a Zoom App's first install**

A first-time install begins when someone clicks "Add" on a Zoom App in the Marketplace. To ask for that user's authorization, the request has to identify the app (`client_id`), ask for a code (`response_type=code`), name the return address (`redirect_uri`), and include the PKCE challenge (`code_challenge`, with `code_challenge_method=S256`) plus a random `state`. PKCE is short for Proof Key for Code Exchange. All six go as query parameters on `GET https://zoom.us/oauth/authorize`, the first request of what the Zoom plugin's Zoom Apps SDK OAuth reference calls web-based OAuth.